Counsel at a European lender is finishing an internal review of an AI model that judges loan applicants' creditworthiness, and a colleague asks whether that one document is all they need to produce.

It may not be. According to the aia-generation skill in the AI Governance plugin of Anthropic's claude-for-legal repository, EU AI Act Art. 27 requires a fundamental-rights impact assessment (FRIA) for certain deployers of high-risk AI systems: public bodies, private entities providing public services, and certain creditworthiness and insurance-risk-assessment use cases. The skill has Claude check each regime for a FRIA or an equivalent fundamental-rights or human-rights assessment. Where one is required, Claude flags it in the recommendation and conditions as a separate deliverable and does not treat the AI impact assessment as a substitute. The skill also says EU AI Act article numbers should be verified against the Official Journal text.